Anthropic's paste-versus-upload test measured two ways of giving Claude a table: pasted into the prompt, or uploaded with the Files API and queried through code execution. The data was a public CSV of 1,862 rows. Its 25 aggregate questions covered sums, filtered counts, group-bys and a date filter, and pandas computed the reference answers. Prompt caching was used in neither approach. On Claude Sonnet 5 the upload cost about a twelfth as much as pasting, and Claude Opus 5 followed the same pattern.